**Sample values to replace when installing self-hosted Claude Managed Agents on Kubernetes**

Several commands and files in a Kubernetes install of self-hosted Claude Managed Agents carry example values. This table says what belongs in each place.

| Sample | Where it appears | Replace it with |
|---|---|---|
| `us-docker.pkg.dev/my-project/cma` | `REGISTRY` before the image builds, and `image.registry` | A registry that the cluster can pull from |
| `linux/amd64` | `PLATFORM` | Your nodes' architecture |
| `1.2.3` | `TAG`, and the top-level `release` value | The release's version, after the `v` in the archive's name |
| `sk-ant-...` | `UPSTREAM_KEY` in the temporary file `secrets.env` | Your Claude API key, edited in by hand |
| `'...'` | `CREATE ROLE cma_server LOGIN PASSWORD '...';` | The value of `PG_PASSWORD`, which `openssl rand -hex 32` generated into `secrets.env` |
| `host=10.20.0.5` | `database.url` | Your PostgreSQL database's address |
| `my-cluster` | `gcloud container clusters describe my-cluster --format 'value(endpoint)'` | Your GKE cluster's name |

Three of these values meet in the server chart's values file, `cma-server-values.yaml`, shown here for a new install:

```yaml
earlierNames: false
release: 1.2.3
image:
  registry: us-docker.pkg.dev/my-project/cma
database:
  url: host=10.20.0.5 port=5432 user=cma_server dbname=cma_server sslmode=require require_auth=scram-sha-256
environments:
  - name: default
    namespace: cma
```

Drop `require_auth` from the URL when the database doesn't store passwords as SCRAM. Keep `TAG` equal to the release's version, since both Helm charts expect images tagged that way. Omitting `release` does not break the install, but the chart will reject every later `helm upgrade`, including one that changes only a setting.

The `gcloud` command prints the cluster's API endpoint. That address is usually public, and this install lets sandboxes reach the public internet, so you list it under `egress.clusterCIDRs` when installing the sandboxes to block it.

Protect `secrets.env` with `chmod 600`, and delete it once the server's Secrets exist.